Getting a rejected Claude API call working again takes two steps in Claude Managed Agents (beta): locate the affected calls in the code of the `limited` networking cloud sandbox, then relocate them outside it. A developer whose script fails with another organization's key might consider pasting in a credential from the organization that runs the session. That substitution must not be made, whether with an access token or an API key, as a way around the Claude API restrictions on limited sandboxes.